**Is `enabled: false` on a browser action just a hint to Claude, or does something enforce it?**

It's enforced, and the SDK does the enforcing. In the browser toolset class (beta, Python and TypeScript SDKs), each browser action is called a member, and the driver's `configs` option can disable any of them:

```typescript
const browser = new MyBrowser(backend, {
  configs: { navigate: { enabled: false } }
});
```

`MyBrowser` stands for your own driver class. With this setting, a call to `navigate` is refused by the SDK before your code runs. The class may still contain a working `navigate` method, but that method never executes for the refused call.